Request details that can contain cookies or API keys are among the session data that still travels to Anthropic, even when the program handling those requests is hosted in the organization's own network. Anthropic gave this caveat on December 18, 2026, when it announced the beta of the self-hosted Agent Proxy for Claude Code, the Linux program that sits between self-hosted Claude Code sessions and the services they call.